**When the Claude for M365 task pane hits an error, how much stack trace does my collector actually get?**

A short one. Diagnostic log records, the warning and error logs that the add-in sends to a custom OpenTelemetry collector, can include `stack_frames` with at most three frames. Each frame gives a function name, a script file or URL, and a line number, and the error message is left out. By default the add-in trims every URL to its scheme, host, port, and path. A `pane_crash` record can add `code_position`, `code_positions`, and `react.component_positions`. These locate an uncaught error within the add-in's own script files, with each position given as a file name, line, and column.